**`from_session_thread_id` and `from_agent_name` on a workflow prompt**

`from_session_thread_id` holds the primary thread's ID on the prompt event of a workflow run thread in Claude Managed Agents (beta), while the API leaves `from_agent_name` unset. The prompt is the first `agent.thread_message_received` on the run thread's own stream, and it stays on that stream. Its author is the workflow, a program that the primary thread's agent writes and the server runs. Don't parse the prompt, because the API makes no guarantee about its text.